No choice of key owner rescues certain requests sent from a Claude Managed Agents (beta) cloud sandbox with `limited` networking. The Claude API restrictions on limited sandboxes reject some calls with a key from any Claude organization, including the organization that runs the session. A script in the sandbox meets this rule when it asks the Claude API to delete a memory store.